**`group.id` and `group.display_name` for model groups**

`group.id` and `group.display_name` both describe a model group (a family of models) returned by the Claude API's `GET /v1/organizations/rate_limits`, with different guarantees. `group.id`, for example `rlg_01VPTCmyiu5ZLsWkcxYG2pY8`, is opaque, identical in every organization and never changes. `group.display_name`, for example `Claude Sonnet 4.x`, is a human-readable name meant for display only, and it may change.